OpenText SDP is a plugin listed on the Claude marketplace. Its listing describes it as a way to connect AI assistants to OpenText delivery products so that the assistants can securely search, create, and update work items and delivery data. The connection therefore covers both finding existing records and writing to them, since an assistant can add new items as well as change ones already held in the OpenText product.